Kaveh Iyer is writing an integration test for a script that removes retired skills. The script works, but his test needs something concrete to assert on after the call comes back, and he has been checking only that no exception was thrown.

The Claude API's Delete Skill endpoint, `DELETE /v1/skills/{skill_id}` in the beta reference, returns a `BetaDeletedSkill` object. A successful call with status 200 looks like this example:

```json
{
  "id": "skill_01JAbcdefghijklmnopqrstuvw",
  "skill_id": "skill_01JAbcdefghijklmnopqrstuvw",
  "type": "skill_deleted"
}
```

In this response the `type` field reads `skill_deleted`, and the skill's identifier appears twice, once under `id` and once under `skill_id`. Kaveh's test now checks for status 200, confirms that `type` is `skill_deleted`, and compares `skill_id` with the ID he sent in the path.